**Q: agent-to-agent messaging in the Claude Cookbook latency team recipe: how, and can one message go to several agents?**

It can. In the Python recipe "Multi-agent teams under latency pressure and budgets", every agent, lead or helper, has a client-side tool called `send_message` that reaches one or more teammates. Both parameters are required: `recipient_ids`, an array of strings with at least one entry, and `content`, a string. The message is appended to each recipient's next tool result. Here `tool` is the recipe's helper, which takes a name, description, properties and required list:

```python
SEND_MESSAGE = tool(
    "send_message",
    "Send a message to one or more other agents on your team. It is appended to their next "
    "tool result.",
    {
        "recipient_ids": {"type": "array", "items": {"type": "string"}, "minItems": 1},
        "content": {"type": "string"},
    },
    ["recipient_ids", "content"],
)
```